**Variables that `ant beta:worker poll --on-work` sets**

The `ant beta:worker poll --on-work` poller claims work for self-hosted Claude Managed Agents (beta) and calls your spawn script, which launches a sandbox for each session. It sets four environment variables for that script:

- `ANTHROPIC_WORK_ID`
- `ANTHROPIC_ENVIRONMENT_ID`
- `ANTHROPIC_SESSION_ID`
- `ANTHROPIC_ENVIRONMENT_KEY`

`ANTHROPIC_BASE_URL` is not among them. The script sees that variable only when you have set it yourself on the host where the poller runs.